`<frontend_aesthetics>` is a general-purpose prompt of about 400 tokens that Anthropic developed and published on November 12, 2025 in "Improving frontend design through Skills". Anthropic says it is compact enough to load without bloating context, even when loaded as a skill (an on-demand instruction document), and that it dramatically improves frontend output across typography, color, motion and backgrounds. It opens:

```
<frontend_aesthetics>
You tend to converge toward generic, "on distribution" outputs. In frontend design,this creates what users call the "AI slop" aesthetic. Avoid this: make creative,distinctive frontends that surprise and delight.
```